**Q: My manager wants a single sentence on how reliable Claude API Priority Tier is. We have an old commitment that's still running. What's accurate to say?**

Something like: "Priority Tier targets 99.5 percent uptime for traffic inside our committed capacity." Both qualifiers matter. The 99.5 percent figure is a target that Anthropic pursues by giving these requests prioritized computational resources. It also stops at the edge of your commitment, meaning the input and output tokens per minute you contracted for. Requests above that amount fall back to standard tier, which has best-effort availability. Add a second sentence if you can: service tiers are legacy and commitments aren't sold anymore, so your organization keeps Priority Tier through its contract end date.